So that all HTML pages from Anthropic's small-business plugin end the same way, each one finishes with a single understated line of credit. On the sample page it says "Generated by **Cash Flow Snapshot** — Small Business", with the name in bold.

```html
<footer class="page-footer">Generated by <strong>Cash Flow Snapshot</strong> — Small Business</footer>
```

The line is kept quiet through two design tokens (CSS variables): `--text-xs` for its size and `--line` for its color. `artifact-style.md`, the plugin's shared style file, specifies it as the footer component, with the class `page-footer`.